Which price-based ratio fits a company depends on what kind of company it is. A profitable retailer or consumer business with a stable capital structure is suited to Price/Earnings (P/E), the most widely used such ratio. A financial institution is well served by Price/Book (P/B). A company that does not make a profit can be compared on Price/Sales (P/S). Anthropic's initiating-coverage skill, in the equity-research plugin of the anthropics/financial-services repository, groups these in its `valuation-methodologies.md` file as the equity value multiples of trading comparables analysis.